Every time Dmitri, a platform engineer, wants help with a proposal, he copies wiki pages and code snippets into the chat by hand. He suspects there is a better way, but he doesn't want to lose his say over what Claude can reach.

Connectors solve the copying. A connector lets Claude work directly with a system, and one has to be added for each tool Claude should use. For a design doc in Claude Cowork, Dmitri adds the Atlassian Rovo connector to reach Confluence, adds GitHub for code and past architecture decision records, and optionally adds Notion. Adding one connector does not cover the other tools on that list, so he connects each separately. He controls the permissions and access throughout.